**Avoiding double-counted or dropped stoppages**

A stoppage gets counted twice, or lost, when a production report has to reconcile two sources of downtime that come in different shapes. That is the failure one Claude for Manufacturing skill is written to prevent. Because the daily report already takes downtime events from the manufacturing execution system (MES) or historian export, the skill treats a diagnosis record as a "row in that same log" and not as a second feed. Matching shapes leave nothing to reconcile. This is the stated reason the breakdown-to-next-report skill permits no transformation between `breakdown-diagnosis` and `daily-production-report`.